An IDE import prompt for `MessageCreateParams` can be misleading in a project that uses the Anthropic Java SDK, because the simple name belongs to two classes. The package should match the kind of Claude API call. A regular request uses this import:

```java
import com.anthropic.models.messages.MessageCreateParams;
```

A request for a beta feature, sent through `client.beta().messages()`, takes `com.anthropic.models.beta.messages.MessageCreateParams` and returns a `com.anthropic.models.beta.messages.BetaMessage`.